**My MCP server has health and metrics endpoints without auth. Are they exposed through the tunnel?**

They share a port with the MCP endpoint, which has a route in our Claude Enterprise MCP tunnel.

**Answer:** Yes. A route, along which the proxy forwards requests to a server, exposes every path on its internal host and port. Require authentication on each of those paths.

When an endpoint has to work unauthenticated, its kind decides where it goes:

- **OAuth metadata, token, or registration endpoints** may remain open on the route's port.
- **Anything else**, such as health, metrics, or an MCP server with no sign-in, belongs on a port that has no route.

In your case, either add authentication to the health and metrics paths or move them to an unrouted port.